**Q: Firewall admin here. A colleague at another company sent me their domain list for the Claude Office add-ins. Can I copy it as is?**

Only if their setup matches yours. Claude's Office add-ins (Claude for M365) need network access to specific domains, and the required set is not the same for everyone. It depends on which of two configurations your organization runs:

- **1P:** the organization uses the Anthropic API directly. Users sign in with Claude accounts, and inference goes to `api.anthropic.com`.
- **3P:** the organization uses a third-party platform, meaning Amazon Bedrock, Google Cloud Vertex AI, Microsoft Foundry, or an LLM gateway.

Find out which configuration your colleague uses, and build your allowlist for the one you actually deploy.